**Q: Zoom App. Seeing `zoomSdk is not defined` on one page and `SyntaxError: redeclaration of non-configurable global property` on another. Fixes?**

These two errors have different causes, according to the Zoom Apps SDK troubleshooting guide in the Zoom plugin from Anthropic's knowledge-work-plugins repository.

`zoomSdk is not defined` means the SDK script has not been loaded. Add the script tag:

```html
<script src="https://appssdk.zoom.us/sdk.js"></script>
```

`SyntaxError: redeclaration of non-configurable global property` appears when your code declares `let zoomSdk`. Remove that declaration and reference the SDK under another variable name:

```javascript
let sdk = window.zoomSdk
```

As a shortcut when reading the console, "not defined" points to the missing script, and "redeclaration" points to the `let zoomSdk` declaration.